Cumulative compute greater than 10^25 FLOPs, or designation by the Commission, is what marks a general-purpose AI (GPAI) model as having systemic risk under the EU AI Act, according to one classification skill. A plain GPAI model, in its terms, is designed for generality, trained at scale on broad data and able to perform a wide range of distinct tasks competently. The skill is `/ai-inventory` in the ai-governance-legal plugin, and it asks that both definitions be verified against Article 51 and the surrounding text.